Each Monday, a property-maintenance dashboard sends a message to a running Claude session asking for a rundown of unresolved tenant tickets. The developer wants that request filed under a step name of her own choosing in the service's monitoring, so that it reads as part of her workflow.

In Python, this takes an OpenTelemetry tracer and a `with` block around the Anthropic SDK call. `trace.get_tracer` returns a tracer for the service, and `start_as_current_span` opens a span, a named record of one operation. The call inside it goes through the SDK's `beta` namespace, and `session` is an existing session.

```python
from opentelemetry import trace

tracer = trace.get_tracer("my-service")

with tracer.start_as_current_span("summarize_issues"):
    client.beta.sessions.events.send(
        session.id,
        events=[{"type": "user.message", "content": [{"type": "text", "text": "Summarize the open issues"}]}],
    )
```

Her `summarize_issues` span then contains the SDK span, and the SDK span contains the Claude API span.